**`mouse_move` and `hover`: what each accepts**

`mouse_move` takes a `target` of type `CoordinateTarget`, so the only place it can send the pointer is a coordinate. `hover` takes the broader `target: Target`, which covers a coordinate as well as a referenced element (one tagged with a reference like `[ref_2]` by `read_page`), and it positions the pointer there without clicking. The two are pointer members of `browser_toolset_20260801`, the browser use tool in the Claude API, and each has an optional `tab_id` defaulting to the active tab. Your application runs both calls and validates any coordinates against its viewport.